Pointing existing Bedrock code at a different hostname does not finish the job of reaching Claude through Anthropic's stack on AWS. Besides the base URL, expect differences in request headers, model IDs, API format, streaming format, the SDK package and client, and the regions you can use. Requests can still be signed with SigV4, though the signing context is different. A new Anthropic organization is provisioned as well. This is the scope of migrating from Amazon Bedrock to Claude Platform on AWS.